Staff at a public library have a new reference chatbot, built on Claude through Google Cloud's Vertex AI, that looks up current information online. Patrons keep walking to the desk with the same question: "How do I know this is right?" The chatbot shows only the final answer, so the librarians redo the lookups by hand.

The remedy is to display the citations that Claude's built-in web search tool returns. Its response includes `CitationsWebSearchResultLocation`, the specific text citations supporting Claude's statements. The library's developer can render them inline with links back to the original pages and highlight the cited text.

Patrons can then verify Claude's sources for themselves and understand how it arrived at its conclusions. The citation system helps build trust because it shows the evidence behind Claude's responses.